**What kinds of things can go in an agent's `skills` array? (Claude Managed Agents, Go SDK)**

Two kinds. In Go and C# the array is spelled `Skills`, and in Claude Managed Agents (beta) it accepts:

- **Pre-built Anthropic skills**, which cover common document tasks: PowerPoint, Excel, Word, and PDF handling.
- **Custom skills**, which you write yourself and upload to your workspace.

The array is one of two routes by which a skill, a reusable file-based package of expertise, reaches an agent. The other is a GitHub repository mounted on the session. Skills found there need no upload and no array entry, but they load without review, so mount only repositories you trust. Self-hosted sandboxes don't support GitHub repository resources. On Amazon Bedrock, agents get skills from folders instead.